To have Zoom Video SDK cloud recordings written to one's own S3 bucket, the place to go is Developer Portal → Account Settings → General → Communications Content Storage Location. Recordings saved this way are found in the bucket under a dated path:

```
Buckets/{bucketName}/cmr/byos/{YYYY}/{MM}/{DD}/{GUID}/cmr_byos/
```

Both the setup location and the path structure are listed in the Zoom plugin's `build-zoom-video-sdk-app` skill for the feature named BYOS, or Bring Your Own Storage.